Priya has inherited a virtual-showroom project from a contractor who left no notes, and she wants a known pairing of game engine release and Zoom video package to compare against what sits in the project folder.

One recorded pairing appears in the Unreal "Versioning and Compatibility" reference of the partner-built Zoom plugin for Claude, kept in the GitHub repository anthropics/knowledge-work-plugins under `skills/meeting-sdk/unreal`. That reference listed the locally observed Zoom Meeting SDK package for Unreal as follows:

- Version: `v6.1.5.43366`
- Unreal Engine version: `v5.4.3`
- Package name: `zoom-meeting-sdk-unreal-engine-6.1.5-full`

These values describe the package that was observed locally when the reference was written. They are a record of that one package, so Priya compares her folder's name, version string and engine release with the three values and writes down any difference she finds.